Anthropic's warehouse skill skeleton, released June 3, 2026, has a section titled "Date windows & timezone — decide before you query". It tells Claude to settle these points before running anything: the convention for an as-of date versus trailing-N days, and the default timezone, which has an exception for certain reporting rollups. "Last week/month" means the last complete calendar week or month, not a trailing 7 or 30 days. Because some tables settle late, Claude is to anchor on `MAX(date)` and not on "yesterday".